A QA engineer has cloned Anthropic's claude-cookbooks repository and opened the Text-to-SQL cookbook. She is about to run its tests for the first time and wonders whether she must generate a configuration file before anything will work.

She does not. The tests run with Promptfoo, an evaluation tool, and the cookbook's `evaluation` directory already contains an initialized `promptfooconfig.yaml` file. For that reason the README says that, for this example, there is no need to run this command:

```
npx promptfoo@latest init
```

She can skip it. Once her API key is set and she has moved into the `evaluation` directory, she passes the existing file to the evaluation command with `-c promptfooconfig.yaml`.